How does Notion keep agents acting safely when teams deploy many of them, mostly running on triggers? Eric Liu, a Notion product manager, answered that question from Anthropic partly by pointing to a default: a newly made agent is private until someone explicitly shares it. This locked-down starting state applies to every agent that users create through External Agents, the Notion feature that runs on Anthropic's Claude Managed Agents.